The writing-quality items in the initiating-coverage skill's report checklist are six checks on the prose of an equity research initiation report. Claude leads with numbers rather than generic statements, uses "vs." instead of "versus", quantifies everything, gives specific examples in place of vague statements, keeps a professional tone throughout, and leaves no typos or grammatical errors. The skill is part of the equity-research plugin in Anthropic's anthropics/financial-services repository.